**Q: Is there anything in the Claude Agent SDK that intercepts a prompt the way `@input_guardrail` does in the OpenAI Agents SDK? I'd like to keep my structure similar.**

The closest structural match is the `UserPromptSubmit` hook. A hook is a callback that you register on `ClaudeAgentOptions`; this one fires before the prompt reaches Claude and is able to block it.

Know one limitation before you adopt it. As of March 9, 2026, in the Python Claude Agent SDK, a blocked prompt left `ResultMessage.result` as an empty string, and the `reason` that the hook returned was not surfaced to the caller. So if your hook returns `{"decision": "block", "reason": "I need a dollar amount to process this."}`, that text does not appear in the result. When the rejection wording has to reach the user, a plain function called before the client starts controls its own return.